# Briefing: what `make reset` can get wrong in the Long-Horizon Coding Agent Demo

Anyone forking Anthropic's archived `anthropics/riv2025-long-horizon-coding-agent-demo` repository should know two hazards of the `make reset` target, both recorded in `LEARNINGS.md`.

**It can act on the wrong repository.** The Makefile's default names the original deployment's repo:

```makefile
GITHUB_REPO ?= <ORIGINAL_OWNER>/<ORIGINAL_REPO>
```

`make reset` reads this value when it closes issues and deletes branches. On a different deployment, running it without an override would hit the wrong repository. The recommended remedy is to drop the default so that an explicit override is forced, or to detect the repo automatically:

```bash
gh repo view --json nameWithOwner -q .nameWithOwner
```

The checklist for new forks covers this before any infrastructure is deployed: `GITHUB_REPO` is set in the Makefile or a `Makefile.local` file, together with `AGENT_RUNTIME_ID`, `EXECUTION_ROLE_ARN` and `VPC_ID`. That same preparatory stage includes `unset AWS_REGION` (or confirming it is the target region), regenerating `infrastructure/package-lock.json` by deleting it and running `npm install`, and `cdk bootstrap aws://<ACCOUNT_ID>/<REGION>`.

**It can leave state behind.** A stale `agent_state.json` on EFS, the file system volume the container mounts, survived `make reset`. A code fix that deletes state files before the subprocess starts was applied to `bedrock_entrypoint.py`. For a truly clean slate, `LEARNINGS.md` also suggests that `make reset` optionally remove the EFS `generated-app/` directory, and sketches this target:

```makefile
reset-efs:
    # Run inside a container that mounts the EFS volume
    aws ecs run-task ... --command "rm -rf /app/workspace/agent-runtime/generated-app"
```

The alternative it offers is to document that `make reset` alone is not sufficient for a fully clean EFS state.